**A gentle notice became an invalid-value report**

A consultant inherits a client's old configuration for a third-party (3P) deployment of Claude Desktop. The handover note says to ignore the deprecation messages, but the app now reports invalid values.

In a breaking change for 3P deployments, Claude Desktop v2.37337.1 (2026-10-13) removed the deprecation notices for spellings that stopped being accepted on October 7, 2026:

- header maps written as a string or list
- `inferenceGatewayAuthScheme: "auto"`
- the `ask-session` permission value
- older `managedMcpServers` entry forms
- the `orgPluginSettings` record form

From that version, such a value was reported like any other invalid value. The consultant should search the configuration for each of the five and rewrite it. The replacements are listed in the Claude Desktop release notes for v1.40609.0.